# Choosing `"error"` or `"drop_block"` for Stale Thinking Blocks

A thinking block from Claude Sonnet 5.5 is bound to the system prompt, `tools` array and earlier messages that produced it, together called the conversation prefix. A block replayed after the prefix has changed is stale. The Claude API's beta setting `thinking.block_binding.prefix_mismatch_behavior` decides what happens to such a block.

## First question: when was the account created?

| Account creation date | Prefix-binding enforcement |
|---|---|
| On or after August 31, 2026 | On by default: a stale block gets a 400 |
| Before August 31, 2026 | Only after opting in |

For an older account, opting in has two parts. The request sends the `thinking-binding-controls-2026-08-01` beta header, and it sets `prefix_mismatch_behavior` to one of the two values below.

## Second question: stop or continue?

**Choose `"error"` when an edited history should halt the request.** The API rejects any request that replays a stale thinking block. This suits code that is never supposed to change earlier turns, because a mismatch then shows up as a failure.

**Choose `"drop_block"` when the request should go through.** The API removes the stale block, records the removal in `input_transformations`, and processes the rest. Claude continues without the reasoning that the dropped block held.

Both values need the beta header. In the Python SDK they are written this way and passed to `client.beta.messages.create`:

```python
betas = ["thinking-binding-controls-2026-08-01"]

strict_thinking = {
    "type": "adaptive",
    "display": "summarized",
    "block_binding": {"prefix_mismatch_behavior": "error"},
}
lenient = {**strict_thinking, "block_binding": {"prefix_mismatch_behavior": "drop_block"}}
```

Neither value matters for a request whose prefix is identical to the one that produced the block.